# Which message a turn answers in the TypeScript Agent SDK

An application built on the TypeScript Agent SDK sends `SDKUserMessage` objects and receives frames from Claude Code. The `user_message_uuid` field links the two. It appears on the `SDKResultMessage` and on certain reply frames, and holds the `uuid` of the message that the turn is answering. The `uuid` on a sent message is optional, and Claude Code has nothing to echo without it, so set it on every message you intend to match.

The answered message depends on what started the turn. Below, a *regular* message is one you sent without `isSynthetic: true`, and a *pickup* is Claude Code taking in a regular message of yours between tool calls.

**Regular message.** The turn answers it from start to finish. Messages sent close together can be merged into one turn, and the field then names only the last; the `user_message_uuids` list (v0.3.259 or later) covers all of them.

**Message with `isSynthetic: true`.** The turn begins by answering it and moves to the regular message after a pickup. Synthetic turns echo nothing before v0.3.265.

**Continuation under `CLAUDE_CODE_RESUME_INTERRUPTED_TURN`.** Claude Code generates a prompt to continue an interrupted turn. If that turn's last prompt was a regular message of yours, whether it opened the turn or was picked up during it, the continuation answers it at first (echoed on v0.3.268 or later). Otherwise it begins by answering none of your messages. A pickup redirects it in both cases, and `resume_reason` separates its frames from those of the interrupted attempt.

**Any other prompt Claude Code generated.** Frames carry no echo at first, because no message of yours is being answered. After a pickup the turn answers the picked-up message; that echo needs v0.3.265 or later, and earlier versions echo nothing on these turns.